The `morning-plant-pulse` skill in Claude for Manufacturing blocks any downtime record from the plugin's `breakdown-diagnosis` skill that has no `safety_flagged` value. A blocked record is listed first, under "Blocked — safety status unknown", and is held out of both downtime rankings (by minutes and by frequency), the totals, the pricing and every downtime figure stored in the day record. MES and historian rows are untouched. The stored day record's `data_problems_count` equals the count of the Data problems table.